Rosa manages platform administration at a logistics firm, and she keeps a spreadsheet where team leads are supposed to note whenever they change a workspace's request for a clearance grant. People forget, so the sheet drifts from reality.

The Claude Compliance API already records these changes. A call to `GET /v1/compliance/activities` returns a `platform_clearance_workspace_grant_request_set` activity whenever a workspace's clearance grant request is created or updated. Rosa can narrow the feed to that type:

```
GET /v1/compliance/activities?activity_types[]=platform_clearance_workspace_grant_request_set
```

Each entry names the clearance grant type in `grant_type` and the affected workspace in `workspace_id`. The `opt_decision` field shows whether that workspace is opted in or out of the grant. A brand-new request and an edit to an existing one both appear under this same type.